**`503` with `X-Proxy-Error: too-many-tunnels`**

A `503` carrying `X-Proxy-Error: too-many-tunnels` from the proxy of Anthropic Sandbox Runtime (srt) means that the cap on simultaneously terminated tunnels has been reached. Even a CONNECT that would have carried no TLS gets this answer. Separately, a tunnel is closed when its TLS handshake is still unfinished 10 s after the CONNECT. Both figures apply with `tlsTerminate` and are defaults: the cap of 256 tunnels is `maxTunnels`, and the 10 s deadline is `handshakeTimeoutMs`.